Marcus runs sales operations and wants Claude to look up deals for his team by this afternoon. His shortcut is to connect Salesforce with his own login, which can see far more records than most of his colleagues can.

Claude Tag admins should always connect a dedicated account for Claude, such as `claude@yourcompany.example.com`, and never a personal login. A connector links Claude to a service, and anyone in a channel where that connector applies can use it through Claude. Whatever the connected account can reach therefore becomes available to every member of those channels. With Marcus's login, each channel member could get to everything he can see.

He should create a separate Salesforce account for Claude, following the Connect Salesforce guide, and check where the new connector will apply before he adds it.